# Troubleshooting: type mismatches on Bedrock `List` calls in the Anthropic Go SDK

**Applies to:** the beta `client.Beta.Bedrock` namespace of the Anthropic Go SDK.

## Symptom 1: a generic page helper rejects the session list

```go
func handlePage[T any](page *pagination.PageCursor[T]) { /* ... */ }

sessions, err := client.Beta.Bedrock.Sessions.List(ctx, sessionListParams)
handlePage(sessions) // does not compile
```

**Cause.** `Sessions.List` takes `anthropic.BetaBedrockSessionListParams`, calls GET /v1/sessions, and returns `*pagination.BidirectionalPageCursor[anthropic.BetaManagedAgentsBedrockSessionListItem]`. The `List` methods for agents, agent versions, session events, threads, thread events and memory stores return `*pagination.PageCursor` instead.

**Fix.** Give the session list its own helper.

```go
func handleSessions(page *pagination.BidirectionalPageCursor[anthropic.BetaManagedAgentsBedrockSessionListItem]) { /* ... */ }
```

## Symptom 2: a page variable has the wrong element type

A variable declared as `*pagination.PageCursor[anthropic.BetaManagedAgentsBedrockAgent]` cannot hold the result of `Agents.List`.

**Cause.** Agent and memory store lists hold `ListItem` types.

- `Agents.List(ctx, params anthropic.BetaBedrockAgentListParams)` calls GET /v1/agents, and its elements are `anthropic.BetaManagedAgentsBedrockAgentListItem`.
- `Agents.Versions.List(ctx, agentID, params anthropic.BetaBedrockAgentVersionListParams)` calls GET /v1/agents/{agent_id}/versions, with that same element type.
- `MemoryStores.List(ctx, params anthropic.BetaBedrockMemoryStoreListParams)` calls GET /v1/memory_stores, and its elements are `anthropic.BetaManagedAgentsBedrockMemoryStoreListItem`.

**Fix.** Declare the page with the `ListItem` type, or let `:=` infer it.

## Symptom 3: a memory store variable cannot take the `Delete` result

**Cause.** `MemoryStores.Delete(ctx, memoryStoreID, body anthropic.BetaBedrockMemoryStoreDeleteParams)` calls DELETE /v1/memory_stores/{memory_store_id} and returns `*anthropic.BetaManagedAgentsDeletedMemoryStore`, which is neither the store type nor the list item type.

**Fix.** Assign the result to a separate variable.

```go
deleted, err := client.Beta.Bedrock.MemoryStores.Delete(ctx, memoryStoreID, deleteBody)
```